Months after a former teammate connected claude.ai to a print shop's job-quoting tools, the new maintainer wants to deploy the current software but can't tell whether the old connection belongs to an earlier generation. The tunnel's own page in claude.ai answers that. An MCP tunnel is a research preview tunnel if its page shows a **Beta** badge, shows **Beta token**, or has no **Connect tokens** section. Any one of those three signs is enough. In the print shop's case the **Connect tokens** section is missing, which marks it as research preview. Anyone who already has such a tunnel should first read the "Upgrading from research preview" guidance for MCP tunnels in Claude Enterprise. A separate guide, "Upgrade to a new release", covers moving an install to a later release of the tunnel stack.